The Google Sheets plugin is a listing in the Claude marketplace that connects Google Sheets to Claude. Once the connection is added, Claude can read a user's spreadsheets, analyze what they contain, and update them. The listing sums this up in one line: "Read, analyze, and update your spreadsheets." Its role therefore covers both viewing spreadsheet content and changing it.